**I want my message roundup waiting for me before I open Slack. Can Claude Cowork run it on a timer?**

It can, with a scheduled task. Either ask Claude to set one up or open Scheduled in the sidebar. Assuming you've already saved your sweep as a skill named /message-sweep, a prompt like this sets it up:

```
Set up a scheduled task: run /message-sweep every weekday at 8:00am against Slack, Teams, and Gmail, and post the topic-grouped sweep with drafts to me as a Slack DM.
```

Each weekday at 8:00am the task runs against your live connectors and sends you the topic-grouped list, reply drafts included, as a Slack direct message.